Omar, a teaching assistant, sent 300 practice essays to Claude as one bulk job to draft feedback. His script assumes every output line contains Claude's reply, and it crashes on a few lines that have no text at all.

In the Claude API's Message Batches results, a line's `result` field reports what happened to that request, which is not always a reply. When processing succeeded, `result` contains a Message output. When processing failed, it holds an error response. When the request was never attempted, it gives the reason, for example cancellation or expiration.

Omar's script therefore needs to inspect `result` before looking for feedback. It can read `result.type`, take `result.message` only for `"succeeded"`, log `result.error` for `"errored"`, and note the `custom_id` of essays marked `"canceled"` or `"expired"`.